The recency cutoffs in the discover-brand skill of Tribe AI's Brand Voice plugin decide which sources reach deep fetch, the stage where they are fully retrieved and analyzed. OPERATIONAL, CONVERSATIONAL and CONTEXTUAL sources older than 12 months are excluded, with one exception: if zero sources in a category fall within the 12-month window, the single most recent one in that category is included and flagged as potentially stale. STALE sources are excluded from deep fetch entirely and appear in the discovery report for reference only.